Developers on Claude in Microsoft Foundry who want faster Claude Fable 5.2 responses choose fast mode by where they send the request, with no request parameter involved. First confirm that the deployment is hosted on Anthropic, which is the condition for fast mode there. Next strip `speed` from the request, even if code copied from the Claude API contains `speed: "fast"`. Finally, direct the traffic to a deployment of `claude-fable-5-2-fast`.